**Error: `add_plugins must be a list of { type: "local", path } entries with absolute paths`**

This message comes from `reloadPlugins()` in the TypeScript Agent SDK when an entry in `addPlugins`, the list of plugin folders to load mid-session, has a relative `path` or is malformed. A single bad entry makes Claude Code refuse the entire list; no folder is added and the session keeps its current plugins. Fix each entry so it looks like this, then retry:

```typescript
{ type: "local", path: "/opt/my-app/plugins/reports" }
```

`addPlugins` requires Agent SDK v0.3.301 or later and Claude Code v2.1.301 or later.